**Claude Models on Google Cloud (Google managed): extra headers are ignored**

Claude Models on Google Cloud (Google managed) takes the names of beta (experimental) features in the `anthropic-beta` header, but it reads just one such header per request. Any further `anthropic-beta` headers are ignored, and the betas named in them have no effect. All names therefore belong on one comma-separated line:

```http
anthropic-beta: feature1,feature2,feature3
```

The Claude API behaves differently, as it reads every `anthropic-beta` header that a request contains.